**Probe objects under `transcripts/test-setup/`**

The setup check for a customer-held Amazon S3 bucket in Claude Platform's Enterprise Frontier Safeguards (EFS) has a narrow area for its probe: `transcripts/test-setup/*`. Three statements in the transcripts role's Terraform policy cover it. `SetupCheckWritesItsProbe` allows `s3:PutObject` with `aws:kms` encryption, the bucket key's ARN and `If-None-Match`. `SetupCheckListsItsProbe` allows `s3:ListBucketVersions`, and `SetupCheckRemovesItsProbe` allows `s3:DeleteObject` and `s3:DeleteObjectVersion`. All three require one source identity, which the policy gives no S3 access elsewhere: `anthropic-efs-transcripts-check`.